Regular expressions are the weakest part of a comic-translation tool. Claude describes where each speech bubble sits in a sentence, the developer's pattern pulls four numbers out, and any change in phrasing breaks the parser.

Structured outputs, the Claude API feature for defining a schema that the response follows, removes the parsing. With a schema, Claude returns coordinates as machine-readable JSON in place of prose. A suitable design is an object holding an `[x1, y1, x2, y2]` array for every detected element. For this tool, with field names that the developer picked, a result could look like this:

```json
{"bubbles": [{"box": [40, 62, 310, 198]}, {"box": [402, 90, 655, 240]}]}
```

The prompt should still ask explicitly for pixel coordinates, giving the top-left and bottom-right corners, because Claude handles normalized values poorly.